Leadership work includes tasks that come up again and again, and some of them can become repeatable, AI-assisted workflows that compound over time. Learning to spot which recurring tasks fit that pattern is one of the four items under "What you'll learn" for the Oct 8, 2026 webinar on claude.com called "AI as an Engineering Leadership Multiplier."